`webhook-demo/` is the directory under `managed-agents/self-hosted-sandboxes/` in anthropics/claude-quickstarts that declares the single agent and single environment shared by five webhook-started providers: `cloudflare-containers/`, `cloudflare-worker/`, `daytona/`, `modal/` and `vercel/`. Both resources are created from inside `webhook-demo/` with:

```
ant apply --yes .
```

Each provider's README is its own runbook, covering setup, deployment, registering the `session.status_run_started` webhook in the Console, and testing. The environment key and the webhook secret belong in the provider's own secret store and never in a file in the repository.